# Runbook: a one-week pilot agent on Claude Managed Agents (PHP SDK)

This runbook covers an agent, the stored configuration of model, prompt and tools, that engineers use by day and a scheduler runs at night. Calls use the `beta` namespace and PHP SDK 1.0.0 or later (earlier versions need `type:` on most `::with()` calls).

## Before the pilot

Make `auto` the default permission policy of the agent toolset. The classes are in `Anthropic\Beta\Agents`.

```php
$toolset = BetaManagedAgentsAgentToolset20260401Params::with(
    defaultConfig: BetaManagedAgentsAgentToolsetDefaultConfigParams::with(
        permissionPolicy: BetaManagedAgentsAutoPolicy::with(),
    ),
    configs: [
        BetaManagedAgentsWebFetchToolConfigParams::with(enabled: false),
        BetaManagedAgentsWebSearchToolConfigParams::with(enabled: false),
    ],
);
```

Pass `$toolset` in the `tools` array of `$client->beta->agents->create(...)`. Because `auto` can hold a tool call for approval, the application's loop over the session event stream must be ready to respond.

## During the pilot

The loop recognizes a paused call like this:

```php
if (in_array($event->type, ['agent.tool_use', 'agent.mcp_tool_use'], true) && $event->evaluatedPermission === 'ask') {
    // paused for a decision
}
```

- **Daytime, engineer present:** show the call and send the engineer's decision.
- **Night, nobody watching:** answer `deny`.
- **At any hour:** never reply `allow` to all paused calls, even to keep a run moving.

## Closing the pilot

Archive the agent by ID and log the time. The returned object's `archivedAt` property is a date-time that records when the agent was archived.

```php
$archived = $client->beta->agents->archive($agent->id);
echo "Archived at: {$archived->archivedAt->format(DateTimeInterface::ATOM)}\n";
```

Copy the printed timestamp into the pilot's closing notes.